A platform architect hears that a standards group has agreed on a new way to check a file's size without downloading it. Before planning work around it, she asks whether that agreement alone changes the protocol.

For the Model Context Protocol (MCP) Filesystems Working Group, which applies filesystem semantics to MCP Resources, it does not. Agreement inside the group is the first step, and the rest depends on the kind of change:

- An additive spec change needs WG consensus and then Core Maintainer approval.
- A breaking or fundamental spec change needs WG consensus, then Core Maintainer approval plus wider review.

Both paths go through the Core Maintainers, and only the breaking or fundamental path adds the wider review. She should check which approvals a change has received before treating it as part of the MCP specification.